**Recording approval of a modernization brief**

Approval of a brief in Claude Code's code-modernization plugin is recorded as an approver, a time, and a scope, which is either Phase 1 or the full plan. These go into the brief's approval block, and the rest of the file is left as it was. The tool that writes them is the live pane's sign-off dialog, reached by pressing **sign the brief** or typing:

```
/modernize-sign [name, role]
```